**Q: I want to host my MCP server on a box in our office and connect to it from my laptop over stdio. How do I point the client at it?**

That setup isn't possible with stdio. In the Model Context Protocol (MCP), the stdio transport only works when the client and the server run on the same machine.

The reason lies in how it operates. The client doesn't reach out to a server running somewhere else. It launches the MCP server itself as a subprocess, then communicates with that process through its standard input and output streams. To keep using stdio, run the server on your laptop alongside the client. To keep the server on the office machine, you need a different transport, meaning a different channel for carrying MCP's JSON messages.